# What Claude can reach when it works across Microsoft 365 apps

The Claude for M365 add-ins for Excel, PowerPoint, Word, and Outlook let Claude read from one app and make changes in another within a single conversation. The capability requires a paid Claude plan (Pro, Max, Team, or Enterprise) and a direct sign-in with a Claude account; it is not supported through Amazon Bedrock, Google Cloud Vertex AI, Microsoft Foundry, or an LLM gateway.

Claude's reach during a cross-app task is bounded by what is open at that moment. In Excel, PowerPoint, and Word, Claude reads from and writes to currently open files only. A workbook that sits closed in a folder is outside its reach, however relevant it is to the request. Outlook follows the same principle at the level of a single item: the email or event that is currently open is the one Claude can read from and write to.

The second boundary concerns file handling. Creating a file, opening one, closing one, and switching from one file to another are all actions that Claude cannot perform directly. Those steps belong to the person at the keyboard. Before a task starts, the files need to be open, the add-ins need to be open, and the cross-app feature needs to be turned on.

Consider an analyst who wants a Word memo drafted from an Excel workbook. Asking Claude to find the workbook, or to make a new Word file for the memo, falls outside what it can do. The analyst instead opens the workbook in Excel, opens a document in Word, brings up the Claude add-in in both apps, and then describes the memo. With those pieces in place, Claude can read the figures and write into the open document.